**We sample only a fraction of traces in our app. I assumed the Claude API's own OpenTelemetry export would ignore that and record every request on the server side. True?**

No. The Claude API honors the sampling decision that arrives with the request. W3C trace context travels in the `traceparent` header, which includes a sampled flag saying whether the trace should be recorded. When a request's `traceparent` has that flag off, the API emits no span for it, even if an enabled destination (the configured OTLP endpoint that receives spans) covers the workspace.

So if your app forwards `traceparent` on its unsampled traces, those requests will be absent from your observability platform's API spans as well. When a request seems to have vanished, check the flag that it carried.